Orders reach a bakery's wholesale assistant in clumps, several within a minute and then nothing for half an hour. After each lull the long product sheet is processed from scratch, so the developer considers keeping it stored longer and asks what that costs.

In Claude API prompt caching, storing a prefix is a cache write, priced by TTL, the entry's lifetime. A write costs 1.25× the base input price for the default 5-minute TTL and 2× for the 1-hour TTL:

```json
"cache_control": {"type": "ephemeral", "ttl": "1h"}
```

The 1-hour TTL keeps entries alive across gaps in bursty traffic like the bakery's, but its doubled write cost needs more reads to pay off. If orders arrived steadily, with requests starting under 5 minutes apart, each read would refresh the 5-minute entry and the longer TTL would add only the higher write price.